**Q: I assumed `compact_20260112` under `context_management` in the Anthropic Terraform provider was a plain true/false value. Is that right?**

No, it is a nested object, and the Boolean is inside it. In the `anthropic_models` data source of the Anthropic Terraform provider (`anthropics/anthropic`), every context management strategy carries its own read-only `supported` Boolean. The three full paths are:

```
items.capabilities.context_management.clear_thinking_20251015.supported
items.capabilities.context_management.clear_tool_uses_20250919.supported
items.capabilities.context_management.compact_20260112.supported
```

To learn whether a model supports the `compact_20260112` strategy, read the third path. The parent object also has a `supported` Boolean, at `items.capabilities.context_management.supported`, which covers the context management capability. The flag on each strategy answers the narrower question about that one strategy.